**Cache-preserving forms of request changes (Claude API)**

Cache-preserving forms in Claude API prompt caching cover four kinds of change: tool definitions, system prompt content, per-turn reminders and `effort`. Each one carries the change inside `messages[]`, after the cached prefix, so the bytes already cached stay identical. The four are gated separately. Tool changes need `mid-conversation-tool-changes-2026-07-01` or `inline-tools-2026-09-15`, turn-scoped reminders need `mid-conversation-system-clear-at-2026-08-21`, effort needs `mid-conversation-output-config-2026-07-01`, and a plain system message needs no beta header. The list of supported models is also set per form, so support for one does not imply support for another.